**Tracing an "allows any option at its \*" row in Claude Code**

A row under the Claude Code startup banner that names an allow rule, says it `allows any option at its *`, and ends with `use an exact value` points at a `Bash` rule whose `*` comes too early, such as `Bash(git -C * status *)`. To locate that rule's definition, open `/permissions` and pick the rule. The row is how interactive sessions, from v2.1.305 on, display the "has a wildcard before the rest of the command" warning, whose complete wording lands in the debug log.